Marcus runs a game studio's infrastructure in a single AWS account. He wants to see which programmer made which Claude requests on Amazon Bedrock, but he assumes that requires a second account to hold a role.

It doesn't. With per-developer AWS cost attribution in the Claude apps gateway, the assumed role can live in the gateway's own account. In `gateway.yaml`, the Bedrock upstream (a destination for inference) looks like this:

```yaml
upstreams:
  - provider: bedrock
    region: us-east-1
    auth: {}
    assume_role:
      role_arn: arn:aws:iam::123456789012:role/claude-gateway-bedrock-user
      session_name: email              # or sub
```

The empty `auth` block means the gateway's own role, which only calls STS, the AWS service that issues temporary credentials. `role_arn` names the role to assume, and `session_name` names each developer's session by email, or by user ID with `sub`. Marcus needs a gateway running Claude Code v2.1.281 or later.